**Q: Am I right that Claude for Manufacturing onboarding checks connectors before requesting documents, so it doesn't ask for things our ERP already has?**

Yes. In the `onboarding` skill of the Claude for Manufacturing plugin, bulk document intake is Step 2, and it runs after Step 1 on purpose. Once the live connectors are known, the request list never asks for a document that a connector already covers, for example a part master when the ERP (NetSuite or Infor M3) is connected. Each covered line gets a tag of the form `(skip — <system> is connected)`, such as:

```
Part master / routing export (skip — NetSuite is connected)
```

The tags are generated line by line from Step 1's results. The skill says never to use a fixed list for them.